A lab-notebook assistant saves experiment notes between sessions, and some files have grown long. Its developer wants Claude to read only the part it needs, and was about to add a custom "read some lines" function. Claude's memory tool already covers this with its `view` command, which shows either a directory's contents or a file's contents.

For text files, Claude can include the optional `view_range` field:

```json
{
  "command": "view",
  "path": "/memories/notes.txt",
  "view_range": [1, 10]
}
```

The developer's client-side handler interprets the pair of numbers. A value of `[start_line, end_line]` asks for those lines, so this request returns lines 1 to 10. When the second number is `-1`, as in `[start_line, -1]`, the handler returns everything from `start_line` through the end of the file. Lines are counted from 1.